After a Friday deploy, the sales channel at a boat dealership lost three of Claude's add-ons. The deploy script had sent only the ID of the newly wanted one.

In the Claude Tag API (beta, Claude Enterprise organizations only), an update to the plugins of a Claude Tag Bundle, which gives Claude tools in Slack, replaces the whole list. Every plugin left out is removed, even one added in claude.ai after the list was read, and an empty list removes them all. The fix is to read fresh and send everything, with one ID added or left out, as in this Python SDK code:

```python
client = anthropic.Anthropic()
bundle_id = "capp_011CZkZjLP1cWxj5EtMmdgbq"

current = client.beta.organization.claude_tag.bundles.plugins.retrieve(bundle_id)
client.beta.organization.claude_tag.bundles.plugins.update(
    bundle_id,
    plugin_ids=[*current.plugin_ids, "plugin_01Mr2wP7sU3aJ8vX5cY6nS9t"],
)
```

Entries that don't load can be sent back with the rest.